**Briefing: the recommendation block drafted by the initiating-coverage skill**

Task 3 (Valuation Analysis) of the initiating-coverage skill ends at Step 6 with an investment recommendation block. The skill ships in the equity-research plugin of Anthropic's `anthropics/financial-services` repository.

**Status of the output.** The repository's README says nothing in it constitutes investment advice. Outputs are draft analyst work product for review by a qualified professional, and every output is staged for human sign-off.

**What the block states.** It gives the current price with its date, a 12-month price target, the upside or downside percentage, a rating, the valuation methodology with method weights, and the time horizon. The template's made-up example shows $42.00, a $59.00 target, +40.5% and a rating of BUY / OUTPERFORM.

**Where the target comes from.** Step 5 tabulates discounted cash flow (DCF) analysis, trading comps on a next-twelve-months (NTM) basis and precedent transactions. Each has low, base and high per-share values and a weight. The weighted base values add up to a weighted-average target, which is rounded. Upside equals price target / current price - 1.

**Scenario support.** Step 5 also values bear, base and bull cases and reports a probability-weighted expected value. Each case lists a probability (20%, 60% and 20% in the example), revenue CAGR (compound annual growth rate), EBITDA margin, DCF value, comps multiple and weighted-average value.

**Catalysts and risks.** Key investment catalysts are listed with timing and supporting points, such as "New Product Launch (Q2 2025)" in the example. Risks to the price target are divided into downside and upside groups. Each carries a probability of low, medium or high and an estimated percentage impact, as in "Macro Slowdown (Medium probability, -20% impact)" and "M&A Bid (Low probability, +35% impact)".